**How many tools does Macaly Cloud expose, and which ones cover apps and deployment?**

The Macaly Cloud plugin for Claude provides 20 tools. Seven of them concern apps and deployment: `create_app`, `duplicate_app`, `preview_app`, `publish_app`, `connect_domain`, `get_deployment` and `get_logs`. Three of the names line up with features in the plugin's listing, which says you can preview your work as you build, publish it online and connect your own domain. The remaining 13 tools include the file and media tools and the project tools.